A founder with an outside attorney to call, a paralegal, and someone handling legal questions on their own each fall into a different role when setting up Anthropic's product-legal plugin. Attorneys, paralegals and product-legal ops under attorney oversight choose "Lawyer or legal professional." PMs, founders, business leads and marketing ops with an in-house or outside attorney choose "Non-lawyer with attorney access." Everyone handling it themselves chooses "Non-lawyer without regular attorney access." These three options are presented by the `cold-start-interview` skill in anthropics/claude-for-legal.